**Which organizations can create Plugins through the API**

Being a Claude Enterprise organization is the requirement for creating Plugins programmatically, and there is one further condition: HIPAA readiness must not be enabled for the organization. A team whose organization is on Claude Platform (Claude Console) has no access either. These limits cover the whole Plugins API, so they apply to its Create Plugin endpoint, `POST /v1/organizations/plugins`, as much as to any other Plugins API request.